**Fixing Sentry errors without the paid add-on**

A team with a Sentry organization but no Seer, the paid add-on that provides root cause analysis, can still get pull requests from Anthropic's error-fixing example. In that case the Claude Managed Agents session has only the stack trace to work from, and the pull request it opens states this. The Sentry organization itself remains a requirement. The example with this fallback is the sentry-autofix quickstart in the anthropics/claude-quickstarts repository.